**I'm new to this. If I hook Claude up to my Google Workspace, what could I ask it for, and how would I know where its answer came from?**

Anthropic's April 15, 2025 announcement gives a follow-up scenario as its example. With the Google Workspace integration, which connects Gmail, Calendar and Google Docs to Claude, you can ask Claude to pull together meeting notes from last week, identify action items in follow-up email threads, and search relevant documents for extra context. As for sourcing, Claude provides inline citations, meaning references placed within the answer itself. You can use them to verify the source, which Anthropic says lets you trust that Claude is working from the most recent context.